`refusal` and `model_context_window_exceeded` are two stop reasons that code must handle after migrating from Claude Haiku 3.5 or Claude Haiku 3 to Claude Haiku 5.5. A stop reason is the value in the `stop_reason` field of a Messages API response, which tells the caller why the response ended. Any logic that branches on that field needs a case for each of the two values:

```text
stop_reason: "refusal"
stop_reason: "model_context_window_exceeded"
```